**Counting tool-result and MCP blocks in a beta Claude response (C#)**

Web search, web fetch, the advisor, code execution, bash code execution, text editor code execution and tool search each have a result variant of their own in the Anthropic C# SDK's beta types. That makes seven of the 18 `TryPick*` variants on `BetaContentBlock`: `WebSearchToolResult`, `WebFetchToolResult`, `AdvisorToolResult`, `CodeExecutionToolResult`, `BashCodeExecutionToolResult`, `TextEditorCodeExecutionToolResult` and `ToolSearchToolResult`. MCP is covered separately by three further variants, one for a tool call, one for its result and one for a listing, named `McpToolUse`, `McpToolResult` and `McpToolListing`.